Ana's zip file saved, but the final screen names a spreadsheet and a sales deck that she needs on her new PC.

When the last screen of a Claude Desktop on third-party (3P) export lists items she needs, three causes are worth checking, each followed by a new export:

* On Windows, an export can leave out a file that another program has open, so she closes other programs.
* Versions before 6.6395.0 have a 100 MB limit on some files. If the old device runs one, she updates it.
* For a listed design or slide deck, if she chose **Last 30 days** or **Last 90 days**, she switches to **Everything**.

Should the items remain on the list, Ana asks her administrator to copy her data, meaning her application-data directory and related folders, to the new device.